A session in a Claude Code self-hosted environment (public beta for Team and Enterprise plans) may sit queued after an orchestrator restart. The stop signal, `SIGINT` or `SIGTERM`, caused every running `spawn-runner` hook to receive `SIGTERM` at once, with no notice to Anthropic. If the session's runner never started, Anthropic sends a new request only when `--expected-spawn-seconds` has elapsed, and that defaults to 120 seconds. This behavior belongs to orchestrators launched without `--shutdown-drain-sec`, the flag in Claude Code v2.1.299 or later that lets hooks finish after `SIGTERM`.